A chief of staff worries that a team's shared Claude allowance will run dry while she is traveling, so she has set a daily reminder to check it.

Claude Enterprise plans send alerts for pooled group budgets, the beta feature that gives a group one shared monthly amount. When a pooled budget reaches 50%, 75%, 95%, and 100% of its monthly amount, everyone with the Billing permission gets an email, and a notice for the group appears on the admin home page.

As long as she has the Billing permission, the emails reach her without the reminder, and colleagues who hold that permission receive them too. On the admin home page, she clicks "View group" in the notice to go to the group's row, where "Edit limits" lets her change the amount. She dismisses the notice once she has acted on it.